Running self-hosted Claude Managed Agents on Docker Compose adds one instruction for identifying the SMTP server that delivers risk detection alerts: use its full hostname. A name like `smtp.example.com` is written out completely, with no port attached. The value goes in the settings file, where the setting that receives it is `mail.host`.